The Configuration Interaction Audit, stage 3 of the Claude Security plugin's attack-surface-analysis skill, reports numbers rather than adjectives. It counts the options inventoried and the security-relevant subset; the enforcement points (code locations where a security check executes) analyzed out of the total found; the interaction-map connections, pairs and triples analyzed; and the known combinations recorded as covered. Findings are counted per class and consequence, each with its minimal-set size.